**Redrawing the Claude Code screen without losing text**

To redraw the entire Claude Code screen while keeping the typed input and the conversation intact, press Ctrl+L in the main chat input. Cmd+K is the default for a second action with identical behavior. In the keybindings file, under the `Chat` context, Ctrl+L corresponds to `chat:clearInput` and Cmd+K corresponds to `chat:clearScreen`.